`chatSessionRetentionDays`, `taskSessionRetentionDays`, and `codeSessionRetentionDays` are configuration keys that make Claude Desktop on third-party (3P) delete chats, tasks, and Code sessions after a period without activity. Each takes a number of days from 1 to 3650 and covers one kind of session. A kind left unset is kept until the user deletes it, which is the default for everything except incognito chats. On a Claude apps gateway, and before Claude Desktop 19.28495.0, use `coworkSessionRetentionDays`, the earlier name of `taskSessionRetentionDays`.